**Release day checklist: which conversations get the new prompt and tools, and is there an exception?**

New conversations get the updated `system` and `tools`. Running ones on Claude models with preserved thinking, such as Claude Sonnet 5.6, keep the values from their last successful request, since editing those fields can invalidate existing thinking.

The exception is safety. When the release removes a tool or changes an instruction for safety, running conversations need that change as well, delivered by appending. For a removed tool, add a system message with a `tool_removal` block, which needs a beta header. For a changed instruction, add a `role: "system"` message after the newest user message, on a model that accepts them. A system message doesn't guarantee compliance, so also enforce limits in the code that runs your tools.